**We already own a bucket with the perfect name. Can the setup file create the new one under that name?** *The plan is to let the file from the Claude Console build everything for Enterprise Frontier Safeguards.*

Choose a different name. If the setup file creates your Amazon S3 bucket, the `bucket_name` you register must not match a bucket that you already own. The name matters at registration, because the Claude Console fills in the setup file for customer-owned storage (part of Enterprise Frontier Safeguards, in beta) from the details in your Admin API registration. Pick a fresh, globally unique name of 3 to 63 lowercase letters, digits and hyphens, with no dots and a letter or digit at each end.